**`quickdesign video extract-audio`**

`quickdesign video extract-audio` is the QuickDesign CLI command used in the QuickDesign skill's voice-continuity workflow to pull the audio out of segment 1, so that it can serve as the voice reference for later Seedance 2.0 R2V segments. A raw ffmpeg command is given as a fallback:

```bash
quickdesign video extract-audio seg1.mp4 -o seg1-audio.mp3
# OR raw ffmpeg fallback:
# ffmpeg -y -i seg1.mp4 -vn -acodec libmp3lame -q:a 2 seg1-audio.mp3
```

When the resulting file is passed to `--reference-audio` as a local path, the CLI uploads it automatically.